Having just explained a Canadian province's filing rules for one subsidiary, a legal ops analyst worries that she will have to repeat them when a second subsidiary in the same province is added. She won't. The entity-compliance skill in Anthropic's claude-for-legal corporate-legal plugin stores answers about a new jurisdiction in the `custom_jurisdictions` block of `compliance-tracker.yaml`:

```yaml
custom_jurisdictions:
  - jurisdiction: "[State / Country]"
    jurisdiction_type: "[US state / Canada province / EU member state / other]"
    filings:
      - type: "[filing type]"
        due_basis: "[fixed: MM-DD / anniversary month / other description]"
        typical_fee: "[amount or unknown]"
        notes: "[any other relevant information — e.g., local agent required, filing in local language]"
    added_by: "manual"
    added_date: "[date]"
```

The custom definition is applied to all entities in that jurisdiction. Future `--init` runs, which build the tracker from the entity table, use it automatically, as do later entity additions.